**Finding out that a message from another session was held**

A message sent between Claude Code sessions can be held or dropped, and where to look depends on the interface. With `claude -p` text output, check stderr, which says what happened and how to allow the message. In VS Code, the notice about a held message links to the settings file that can allow it. A further warning covers a message from a session that skips permission prompts, which a cloud session may hold and drop. These cross-session messaging notices shipped on November 19, 2026, in version 2.1.328.